A logistics company manages its Claude organization from services in several languages. After a Go engineer switched member-listing code to the non-beta path, a colleague tried the same in Ruby and found that the installed SDK had no such namespace.

The installed version is the thing to check. The non-beta Admin API methods (for members, invites, workspaces, API keys and other organization management), called under `client.organization` in the SDKs and `ant organization` in the CLI, arrived in these releases, announced September 30, 2026:

| Client | Version |
|---|---|
| Python SDK | 1.10.0 |
| TypeScript SDK | 0.130.0 |
| C# SDK | 12.52.0 |
| Go SDK | 1.77.0 |
| Java SDK | 2.67.0 |
| PHP SDK | 0.53.0 |
| Ruby SDK | 1.75.0 |
| `ant` CLI | 1.37.0 |

Upgrading the Ruby service to 1.75.0 gives it `client.organization`. These same releases retain `client.beta.organization` and `ant beta:organization`.